Paid latency levers are changes that can shorten the wait in a Claude API application while raising its cost; fast mode, pre-warming, a longer cache duration, keep-alives and hedged requests are examples. When one fits the workload, it keeps its line on the shortlist of options and is marked as costing more, with its price shown wherever prices are being stated. Hiding such a lever is as much a mistake as pushing it.